Finishing a job in fewer turns can outweigh a higher rate per token. Suppose an agent loop on the Claude API runs the same task on two models, and the pricier one reaches the answer sooner than the other. The total billed for that task may then be lower on the pricier one. This is why a Claude model with a higher sticker price (its listed token price) can be the cheaper choice overall.